**Directories a Claude Code `command` plugin source can't print**

A `command` plugin source in `marketplace.json` runs a shell command that prints a plugin directory's path, and Claude Code then checks that directory. The install or update fails if it has no plugin content at its top level, such as a `.claude-plugin/`, `skills/`, `commands/`, `agents/`, or `hooks/` directory. It also fails if the directory is the one Claude Code was started in or one of its parents, or is a UNC path on Windows. In copy mode, the default, a directory larger than 256 MiB or with more than 20,000 entries fails too.